Delegating a financial question to a dedicated subagent is how the chief of staff agent in anthropics/claude-cookbooks handles budget analysis. The decision under review fills the `$ARGUMENTS` placeholder in the line "Use the financial-analyst subagent to analyze the budget impact of: $ARGUMENTS", which directs Claude to the financial-analyst subagent. That line opens the body of `budget-impact`, a slash command in this Claude Agent SDK recipe.